`/competitive-analysis <company>` is a slash command in the research-agent demo, a multi-agent research system in Anthropic's GitHub repository anthropics/claude-agent-sdk-demos. It asks the system to perform a comprehensive competitive analysis on a company or product that the user names. The demo's README lists it with the description "Analyze companies or products", next to `/research <topic>` and `/market-trends <industry>`. Its definition is a Markdown file:

```
research-agent/.claude/commands/competitive-analysis.md
```